**Letter to the finance lead about our overnight Claude jobs**

Dear Marek,

You asked how we can account for the product-review tagging that runs each night. Here is what Claude Platform gives us.

The job uses batch processing on the Claude API. Our script writes the reviews in the batch request format, submits them to the batch API endpoints, and polls until the results are available.

Token figures come from two places. One is the token counting API, described at `https://platform.claude.com/docs/en/build-with-claude/token-counting.md`. The other is the `usage` object in a Create a Message response, whose counts include cache tokens and thinking tokens.

For the totals you want, the right tool is the Usage and Cost Analytics API, documented at `https://platform.claude.com/docs/en/manage-claude/usage-cost-analytics-api.md`. It has endpoints for usage and for cost, and a query can take dimensions and filters. Three caveats affect your report. The endpoints use a beta header. A query has to stay within limits on its date range and its time buckets, which are the intervals that the data is grouped into. And the documentation states how fresh the data is, so we will read that figure before promising you a delivery time.

Two tasks come first on our side. We need credentials, and those are documented per organization type and platform, so I will confirm which case is ours. We also still pull the legacy reports into your spreadsheet, and Anthropic provides a migration table for moving from those reports to this API. I will go through it column by column and tell you what changes.

Best regards,
Adaeze